Each department at a translation agency has its own Claude workspace and API key, and one developer bills the departments monthly from token counts that she logs to a spreadsheet after every call. Crashed jobs leave gaps in the sheet.

The Usage and Cost Analytics API reports these numbers from Anthropic's side. Anthropic launched it in beta on October 29, 2026, for both Claude Console and Claude Enterprise organizations. Requests need the `analytics-usage-cost-2026-08-24` beta header. Token usage comes from `/v1/organizations/analytics/usage`, and cost comes from `/v1/organizations/analytics/cost`.

Results can be filtered and grouped by dimensions such as model, workspace, API key, and the user or service account behind each request. Grouping cost by workspace gives her one figure per department, and grouping by API key or service account shows which job spent it.